The head of marketing at a freight-quoting startup keeps hearing the same objection from buyers: a richer rival could copy this. She needs a short, convincing answer. The Scale stage chapter of Anthropic's "The Founder's Playbook: Building an AI-Native Startup" recommends asking Claude to help draft a one-page "moat narrative" to inform product marketing. The page tells the story of how the company's data flywheel works, meaning the cycle in which usage produces feedback, feedback produces improvements, and improvements bring more usage. It also states how long that flywheel has been spinning and explains why a well-resourced competitor starting today couldn't replicate it in under two years. In the guide's exercise, this step comes after Claude has identified the three highest-signal behavioral patterns in a summary of the product's interaction data.